A construction-bidding platform runs several services, each pinned to the Claude Opus version that was current when it was built. The developer wants all of them to return bid details in a fixed JSON shape, and wonders which services need a model upgrade first.

Structured outputs on Claude Platform make Claude's response follow a JSON schema sent with the request. These Opus models support the feature:

- `claude-opus-5-6`
- `claude-opus-5-5`
- `claude-opus-5`
- `claude-opus-4-8`
- `claude-opus-4-7`
- `claude-opus-4-6`
- `claude-opus-4-5-20251101`

Any service already using one of those seven IDs can adopt structured outputs without changing models. Note that the Opus 4.5 entry is a dated ID. In the Python SDK, the chosen ID goes in the `model` argument of `client.messages.parse`, next to a Pydantic class describing the bid, passed as `output_format`.